**Why a Claude Code command may be missing from the list**

A command you expected can be absent from Claude Code's command list for two different reasons. The first is eligibility: certain built-in commands are tied to a platform or plan, and users without it don't see them. The second is design, since a small number of available commands are intentionally hidden. For that second group, entering the complete command name runs it even though the `/` menu never displays it.